# Preparing a Machine for the PDF Viewer Plugin

The `pdf-viewer` plugin in Anthropic's knowledge-work-plugins repository on GitHub opens PDFs in an interactive viewer for markup, form filling, approval stamps and signatures. It works through an MCP (Model Context Protocol) server, a program that supplies tools to Claude. Because the plugin runs that server locally instead of reaching a remote connector, the preparation concerns the computer in front of you. These steps cover what the plugin requires.

1. **Confirm the Node.js version.** The plugin needs Node.js 18 or later. The PDF server is launched on your own machine with `npx`, a tool that runs Node.js packages, so check the version on the machine where you will use the plugin.

2. **Consider where your PDFs come from.** The plugin opens both local files and documents from academic sources. Remote PDFs, such as papers on arXiv or bioRxiv, call for internet access, so make sure that the machine is online before you open one.

3. **Skip the credentials.** There is no API key to create and no authentication to configure for the plugin's server, `@modelcontextprotocol/server-pdf`.

4. **Open a document.** Load a PDF into the viewer with this command:

```
/pdf-viewer:open
```

Once the document is in view, `/pdf-viewer:annotate` walks through it to propose, apply and review markup, and `/pdf-viewer:sign` places a signature or initials image on the page. The annotated PDF can be exported from the viewer toolbar.